**Isn't `check-pod-products` in the Print on Demand Listings for Etsy plugin the skill that scans designs for brands and characters?**

No, that job belongs to a different skill in the same Claude plugin, `check-design-rights`. The `check-pod-products` skill looks at the listing text of your print on demand (POD) products in Printify. It checks for four problems: standard titles, missing tags, thin descriptions and copied text. It then lists what to fix first, so you get an order of work along with the findings. Use it when your question is which of your POD products need better text.